The path to the `cma-server` binary depends on the machine's architecture when self-hosted Claude Managed Agents runs on Docker Compose: `linux_amd64` for `x86_64` and `linux_arm64` for `aarch64`. A short shell script therefore reads `uname -m` before calling `sched`, which lists or ends dynamic workflow runs (beta). From the directory containing `docker-compose.yml`, pass the script to `docker compose exec`:

```bash
docker compose exec cma-server sh -ec '
  case "$(uname -m)" in x86_64) plat=linux_amd64 ;; aarch64) plat=linux_arm64 ;; esac
  exec "/opt/cma-server/bin/$plat/cma-server" sched -config /etc/cma-server/config.yaml runs'
```

Here the final word, `runs`, asks for the list of open runs.